From $3.36 USD to $0.42 USD a run: that was the drop for an agent triaging 20 issues on Claude Sonnet 5 in Anthropic's measurements. The higher figure is the job with caching turned off. Reaching the lower one took two Claude Platform levers that cut spend without trading quality. Prompt caching alone gave $0.57 USD, and input trimming, which here means image resizing and tool search, took off the remainder. Anthropic reports the total saving as 88%, or 87.5% when computed from unrounded means.